**I'm new to all this. I saw monday.com listed for a Code with Claude London session and figured it was about their developers using Claude to write code. Is that the angle?**

No, monday.com's part was about the people who use its product. The description of that session, "Building AI-native at enterprise scale: monday.com, Doctolib and Delivery Hero," says that monday.com ships Claude inside the product to users who have never written code. The engineering-focused stories in the session belonged to the other two companies. By the same description, Doctolib governs Claude Code across its whole healthcare engineering organization, while Delivery Hero built an autonomous agent merging more than 100 pull requests (proposed code changes) a day.